Turning screenshots of a user interface into a written bug report calls for a model that reads images and replies in words. Adding a long specification alongside those screenshots calls for plenty of context too. Both needs fit a model that accepts text and image input in a 1M-token context window and produces text output, which describes Claude Sonnet 4.6, a legacy model that is still available.